**The Console is asking where my code runs. What do I pick?**

*I'm working through "Building with the Claude API" on Claude Academy. I clicked Create key expecting a form with a name field, and got a question about where my code runs. Did I go wrong somewhere?*

You're in the right place. When you click Create key on the API keys page, the Claude Console may ask where your code runs before anything else. For this course, choose Somewhere else. After that you fill in the key dialog, which can include Name, Expires, Linked account, and Scope.

Learners who never get that question can go straight to filling in the dialog.